# Bulletin for Cowork and Chat users: what changed on 2026-11-03

This note is for people whose organization runs Claude Desktop as a third-party (3P) deployment and who updated to v4.16336.0.

**The app looks different.** The update brought the new Claude look to 3P deployments, with new colors, icons and type. In Cowork and Chat, Claude's steps and progress notes were gathered behind a single status row. Click the row to open it.

**Project pages lost a switch.** Under Unified Claude, a project's page in a 3P deployment no longer has the Chat and Cowork switch. Sending a message from that page starts a Cowork task. On a computer that can't run Cowork, it starts a chat.

**Scheduled tasks keep trying longer.** When the inference provider can't be reached, a recurring scheduled task in a 3P deployment retries for up to about three and a half hours, where it had given up after about one. Expect a notification at the first failure, another with the final outcome, and one when tasks are waiting for you to sign in again.

**Previews are quieter.** This change to Cowork was not limited to 3P. HTML and SVG file previews stopped showing alert, confirm and print dialogs, even when a button that you click in the page asks for one. A previewed page can begin a download only shortly after you click in it. A preview that hangs no longer lingers under the next file's name, and it stops running once it closes.